**One download function for every attachment, or two?**

*I'm sketching a loop over a claude.ai project's attachments with the Claude Compliance API. Can I write a single `download(id)` helper and move on?*

Plan for two paths. Every entry returned by List project attachments carries a `type` field, which is either `project_file` or `project_doc`, and each value has its own content endpoint:

- `project_file` entries go to Download file content.
- `project_doc` entries go to Get project document content.

Your loop has to read `type` on each entry and call the endpoint that matches it. One page of results can mix both shapes, for example a PDF next to a plain-text requirements document. These endpoints are available only to Claude Enterprise organizations, and they need a Compliance Access Key with the `read:compliance_user_data` scope.